**Some of our saved Claude conversations carry a `"drop_block"` flag from an old bug. What has to be true before I delete the flag?**

The blocks that `"drop_block"` discards must be gone from the stored history. That value of `thinking.block_binding.prefix_mismatch_behavior` (beta header `thinking-binding-controls-2026-08-01`) makes the Claude API skip thinking that fails the prefix check, and each response's `input_transformations` array lists what it dropped. Delete those blocks, and keep the thinking Claude produced after the flag went on. Provided nothing else in the conversation has changed, it will then pass with `"error"`. Fixing the bug alone isn't sufficient, because a saved conversation still contains the change along with the thinking it invalidated.